**Briefing for estimators: what arrives at Gate 3**

Gate 3 is the stop in the rfq-to-quote skill (Claude for Manufacturing plugin) where you, the estimator, turn a geometry estimate into something hours can be derived from. The design step emits one estimate per line under the contract `shared/contracts/geometry-estimate.md`. It always arrives with `approval.status: draft`, because the skill tells Claude never to mark it confirmed.

For a line modeled from a drawing (path C2), expect proposed setups and operations by machine class from the Plant context. They show which faces each setup reaches, the fixture note, and which features each operation cuts. Outside processes appear as their own operations, and each assumption sits on the operation it belongs to.

Expect questions of three kinds: every inferred datum, every assumption that changes the operation list, and every tolerance tighter than the plant has demonstrated on that process. An `inferred` datum is one the drawing references in a feature control frame without identifying its feature, so it was assigned from the dimension scheme. A datum whose feature the drawing does identify is `stated`.

Check the path before relying on an estimate. Path `A` lines were built from text alone, carry `from_text` on every dimension, and support a ROM (rough order of magnitude) but never a firm quote. Path `C1` lines come from an imported STEP file with nothing generated, and STEP import through the connector is unverified. Path `none` lines are repeat parts with no model, priced from routing or actuals after this gate or returned as a question.

Recorded actuals, which are rung 2, do not excuse a line from modeling, and `probable_standard` actuals are not believable enough to do so. The model is your cross-check on them. Ideas in `cost_down_proposals` are internal and never go to the customer.